**Q: If I drop effort low enough, will Claude Fable 5.2 accept `thinking: {type: "disabled"}`? That's how I understood it worked.**

That rule belongs to Claude Opus 5, which accepts `thinking: {type: "disabled"}` when the effort level is `high` or lower. Claude Fable 5.2 has no such threshold: the setting returns a 400 error at every effort level.

Adaptive thinking, where the model determines when and how much to think, is always on for Claude Fable 5.2. Delete the field from your Messages API requests. Effort is still the right lever, just used differently: it controls how deeply the model thinks, so a lower effort level is how you hold down token spend. All five levels are supported, and the default is `high`.